Monitoring code that pulls a version string or a processing time from OpenAI's response headers finds neither after the OpenAI SDK is pointed at the Claude API. Anthropic's OpenAI compatibility layer leaves out both headers, `openai-processing-ms` and `openai-version`. Authentication by header is a different case: code that sets credentials directly can rely on the `authorization` header, which has full support.